**I set `"clear_at": 1`, expecting the instruction to last one turn, and got a validation error. How do I express a duration?**

The field isn't a counter. In the Claude Messages API, `clear_at` (beta, header `mid-conversation-system-clear-at-2026-08-21`) accepts two values: `"never"`, the default, and `"next_user_message"`, which stops the text from reaching the model once a later user message exists. Any other value returns an error like:

```text
messages.3.clear_at: Input should be 'next_user_message' or 'never'
```

For one turn, use `"next_user_message"`. The role is checked as well, and setting the field on anything other than a system message returns:

```text
messages.3.clear_at: clear_at is only permitted on role 'system' messages
```

Both differ from `Extra inputs are not permitted`, which is the error you get on `clear_at` when the beta header is absent.